**The usage dashboard in the Zoom plugin's billing guide**

The partner-built Zoom plugin in the GitHub repository anthropics/knowledge-work-plugins contains a guide titled Minutes Calculation for Billing, stored at `partner-built/zoom-plugin/skills/general/use-cases/minutes-calculation.md`. The guide measures Zoom Video SDK usage in participant-minutes, the sum of each participant's session duration. Among its JavaScript examples is `getUsageDashboard()`, which gathers that usage into one object with four parts: `currentMonth`, `projection`, `previousMonth` and `topSessions`.

The first two parts share one lookup. The function fetches the month's usage with `calculateMonthlyUsage(year, month)` and hands the total to a projection helper:

```javascript
const usage = await calculateMonthlyUsage(year, month);

const projection = projectMonthlyUsage(
  usage.totalParticipantMinutes,
  dayOfMonth,
  daysInMonth
);
```

Under `currentMonth`, the dashboard reports the period, total sessions, total participant-minutes and an `estimatedCost` produced by `estimateMonthlyCost()`, the guide's tiered cost calculator. Under `projection`, it reports projected minutes, projected cost and the daily average.

The `previousMonth` part carries the earlier period, its participant-minutes and a month-over-month change. That change is the difference between the current and previous totals, divided by the previous total, multiplied by 100 and formatted to one decimal place with a percent sign. The last part ranks the month's sessions from the most participant-minutes to the fewest and keeps ten:

```javascript
previousMonth: {
  period: previousUsage.period,
  totalParticipantMinutes: previousUsage.totalParticipantMinutes,
  monthOverMonthChange: (
    (usage.totalParticipantMinutes - previousUsage.totalParticipantMinutes) /
    previousUsage.totalParticipantMinutes * 100
  ).toFixed(1) + '%'
},
topSessions: usage.sessions
  .sort((a, b) => b.participantMinutes - a.participantMinutes)
  .slice(0, 10)
```